# Multiagent configuration in the `anthropic_beta_agents` data source

The Anthropic Terraform provider manages an Anthropic organization and its Claude Managed Agents resources as code. It is in public beta, and Anthropic warns that breaking changes may require configuration updates. Its `anthropic_beta_agents` data source returns agents in a read-only list called `items`. Each item has a `multiagent` attribute, the agent's multiagent orchestration configuration, which is null when the agent is single-threaded. Two nested attributes sit under it: `coordinator` and `multiagent_20261001`.

## The coordinator block

`items.multiagent.coordinator` is the smaller of the two. Its single read-only attribute is `agents`, an Attributes List of the agents that the coordinator may spawn as session threads. Every agent in that list is resolved to a specific version.

The nested schema for `items.multiagent.coordinator.agents` has two read-only attributes. One is `advisor`, whose `model` (String) is the advisor model id. The other is `agent`, which carries an `id` (String) and a `version` (Number).

## The multiagent_20261001 block

`items.multiagent.multiagent_20261001` is organized around three read-only settings:

- `advisor` states whether the session's primary thread can consult an advisor model.
- `subagents` states whether the agent can spawn session threads.
- `workflows` states whether the agent can start workflow runs.

All three settings have the same outer shape, a pair of read-only nested attributes named `disabled` and `enabled`. The `disabled` schemas list no attributes of their own, so the further detail for each setting is found under `enabled`.

```
items.multiagent.coordinator.agents
items.multiagent.multiagent_20261001.advisor
items.multiagent.multiagent_20261001.subagents
items.multiagent.multiagent_20261001.workflows
```